# Self-check quiz: migrating Messages API code to Claude Sonnet 5.6

**1. A request sends `thinking: {"type": "enabled", "budget_tokens": 8000}` to `claude-sonnet-5-6`. What happens?**

It fails with a 400 error, whatever the number:

```text
"thinking.type.enabled" is not supported for this model. Use "thinking.type.adaptive" and "output_config.effort" to control thinking behavior.
```

The fix is adaptive thinking plus an effort level.

**2. Your code never rewrites a message, but the agent gets its tools from an MCP server whose tool list can change. Is there a risk?**

Yes. When a `thinking` block is returned to Claude Sonnet 5.6, the API checks that everything before it is unchanged, and tools are part of what it checks. Pin the server's tool list.

**3. A long conversation is running on Claude Sonnet 5.5, and one of its early messages was edited yesterday. Name your options.**

Finish it on Claude Sonnet 5.5, or drop the failing thinking blocks when continuing on Claude Sonnet 5.6. The answer is the same for Claude Haiku 5.5, and for a running conversation that needs an edit but hasn't had it yet. Dropping uses the `thinking-binding-controls-2026-08-01` beta header with `prefix_mismatch_behavior` set to `"drop_block"`, and it can raise output tokens.

**4. An interface on Claude Haiku 4.5 prints every `text` block. After the switch, the longer notes between tool calls are gone. Where did they go?**

Into `thinking` blocks, which are empty by default. Claude Sonnet 5.6 delivers progress updates longer than a sentence or two there, while Claude Haiku 4.5, Haiku 5.5, Sonnet 5, Sonnet 4.6, Sonnet 4.5 and Sonnet 4 use `text` blocks. An interface that showed updates with `between_tools` on Claude Sonnet 5.5 also stops showing them.